**Q: Our data-analysis bot has Claude run code server-side and consult the advisor tool. Will that design survive on Amazon Bedrock's mantle endpoint?**

It will need rework, because both pieces are missing there. On `bedrock-mantle`, the endpoint behind Claude in Amazon Bedrock, four server-side tools are unavailable: code execution, advisor, web search, and web fetch.

Three agent infrastructure features are unavailable as well: Agent Skills, the MCP connector, and programmatic tool calling. Check your bot for those too.

Tool use itself is supported on `bedrock-mantle`, including the Bash, Text editor, Memory, Computer use, and Browser use tools. These limits describe the `bedrock-mantle` endpoint only. Claude Managed Agents on Amazon Bedrock has a separate endpoint and a separate list of what it lacks.